**I review a lot of corrective-action reports where the numbers drift between sections. With two skills doing the arithmetic, how does `inspection-to-capa` keep its figures consistent?**

It requires a figures block inside the evidence appendix. Every measurement, control limit, ratio and count that the chain states is printed from the computation and listed with it, and the prose quotes the block. This Claude for Manufacturing chain has two member skills, `ncr-writeup` and `root-cause-capa`, and the rule exists so that the two, doing the same arithmetic, do not arrive at two different multiples of the same limit. The skill points to the plugin's `../../shared/computed-figures.md` file for this rule.